An Admin API script that reads `roles` from an RBAC group, or `name` from an RBAC role, will not find those fields once it calls Claude API version `2026-10-21`. Both are gone from the responses in that version. For the group, the field to read is `role_ids`, and for the role it is `display_name`.